Developers who want Claude's guidance on embedding Zoom meetings in a Windows desktop application, from SDK architecture patterns to Windows message loop handling, can find it in the GitHub repository `anthropics/knowledge-work-plugins`. The partner-built Zoom plugin there devotes one skill to the Zoom Meeting SDK for Windows. That skill is stored at `partner-built/zoom-plugin/skills/meeting-sdk/windows/SKILL.md` and is named `zoom-meeting-sdk-windows`.